Human agents might need research time when an answer is spread over multiple sources, and they might differ from one another in how they communicate. Claude addresses both in a customer support chatbot. It can pull together and process material from vast knowledge bases rapidly, and it can be instructed to reflect a brand's tone and values in a consistent way. Anthropic labels these indicators "need for quick information synthesis" and "consistent brand voice."